**My plan: run tools on our own servers so the chat never touches Anthropic. Will a self-hosted sandbox do that?**

No. In Claude Managed Agents (beta), a self-hosted sandbox moves tool execution onto your machines, but the conversation still travels to Anthropic. Both environment types, the Anthropic-run cloud environment and the self-hosted sandbox, send conversation history and tool results to the Managed Agents service, which Anthropic operates. The reason is mechanical: Claude runs on Anthropic's side and has to receive each tool call's result. If your worker (the program you run to carry out tool calls) prints a log file with a bash command, that output goes to the service. The file on disk stays with you. Amazon Bedrock differs, because AWS operates the service there.